**Q: Do I register my MCP server once with the Claude Messages API and then just call it?**

With the Messages API, the server details travel on each request. The MCP connector (beta, so a header such as `mcp-client-2026-11-21` is required) expects two matching pieces every time: the server in `mcp_servers`, and an `mcp_toolset` entry in `tools` that points at it by name.

```json
{
  "model": "claude-opus-5-6",
  "max_tokens": 1000,
  "messages": [{"role": "user", "content": "What tools do you have available?"}],
  "mcp_servers": [
    {
      "type": "url",
      "url": "https://mcp.example.com/sse",
      "name": "example-mcp",
      "authorization_token": "YOUR_TOKEN"
    }
  ],
  "tools": [
    {"type": "mcp_toolset", "mcp_server_name": "example-mcp"}
  ]
}
```

Notice that `mcp_server_name` repeats the server's `name`. Send both parts again on later requests that should use the server.